**Claude Platform on AWS is on AWS, so I figure Opus 4.5 takes that long Bedrock identifier there too. Right?**

No, those are separate platforms with separate IDs. Claude Platform on AWS identifies Claude Opus 4.5 as `claude-opus-4-5`, with no date attached. Microsoft Foundry uses that same undated ID, so one string serves both.

The long form you're thinking of, `global.anthropic.claude-opus-4-5-20251101-v1:0`, belongs to Amazon Bedrock's `bedrock-runtime` endpoint. Check which of the two AWS-related platforms your project uses before you pick the string. Claude Opus 4.5 is a deprecated model with a retirement date of January 22, 2027, and Claude Opus 5.6 is its recommended replacement.